T. Rowe Price has stated an ambition to lead the investment management industry in how AI is applied. The ambition covers three fields: investing, running the firm, and serving clients. It was reported as the firm's own goal in the September 10, 2026 announcement, made with Anthropic, of Claude's expansion across T. Rowe Price's investment organization.